**Q: What's wrong with just asking my LLM judge "Which response is better?"**

It leaves the criteria up to the judge's own priors, and the scores drift across judge versions. That is the objection raised in the audit checklist of the eval-audit-and-sweep skill, from Anthropic's cwc-workshops GitHub repository. The checklist prefers a rubric that lists specific, checkable properties, and gives these as examples: "Does the response include a runnable code block? Does it cite the requested source?" A rubric like that, it says, is more stable and easier to calibrate. It also repeats its preference for a separate independent LLM call for each property on the rubric.